A news site's background worker streams article summaries from Claude and saves them once its PHP loop exits. An editor asks what stops a half-delivered summary from being published, and the developer realises that the code treats every loop exit as success.

The Claude PHP SDK answers this with `isComplete()` on `MessageAccumulator`, the helper class that assembles stream events into a final message. The method tells the worker whether the stream reached its end or stopped early. The check belongs after the loop and before the call to `message()`:

```php
use Anthropic\Lib\Streaming\MessageAccumulator;

// $stream comes from $client->messages->createStream(...)
$accumulator = MessageAccumulator::forMessages();
foreach ($stream as $event) {
    $accumulator->accumulate($event);
}
if (!$accumulator->isComplete()) {
    throw new RuntimeException('The stream ended early');
}

$message = $accumulator->message();
```

With the exception in place, a stream that ended early never reaches the code that saves the summary.